**What's the best cure for stray XML tags in Claude Opus 5's answers? Thinking is off, and my system prompt already says not to reason out loud.**

Switch to adaptive thinking at a lower effort level. With thinking off, Claude Opus 5 can put `<thinking>` and other internal tags, or even tool calls, into its text.

```json
{
  "model": "claude-opus-5",
  "thinking": {"type": "adaptive"},
  "output_config": {"effort": "low"}
}
```

If thinking has to stay off, look at that system prompt. An instruction telling the model not to think makes the tags more likely to appear, so delete it. The same advice about such instructions applies to Claude Sonnet 5.5 when thinking is turned off with `"between_tools"`.